An engineering manager whose team ships an integration built on the Model Context Protocol (MCP) imagines hearing that one of the project's leaders is stepping down while another stays. She wants to know whether project decisions would freeze in the meantime.

Under SEP-2085, created 2025-12-05 and Final, they would not. When at least one Lead Maintainer remains after a departure, the remaining Lead Maintainers appoint the successor. If more than one remains, they choose by majority vote. Until the successor is appointed, the remaining Lead Maintainers keep governing the project.

The SEP calls the principle behind this continuity: those still in place can keep operating and name a successor without disrupting project governance. A different procedure, run by the Core Maintainers, applies only when no Lead Maintainers remain. SEP-2085 is a historical record of the accepted design and does not show changes made after finalization.